**Questions developers ask about the shape of a Claude app eval**

An eval for an application built on the Claude API has three parts: input examples, a runner that feeds each input to the app, and a grader that scores each output.

*Do I have to pick an eval framework first?*
No. No framework has to be adopted, the repository does not need restructuring, and the inputs do not have to follow a special schema. The runner is usually a plain Python script, though a CLI or a pytest suite also serves. Look at how the codebase is already organized and fit the eval into it. The codebase should not be reshaped to suit the eval.

*Can the eval script send its own request to Claude with a copy of my prompt?*
It should not. The runner has to invoke the same entry point that the application uses in production. A Claude call rebuilt inside the script drifts away from production behavior without any warning, and the scores then describe the script's copy instead of the app.

*My product drafts emails, tags documents and answers questions. Is that one eval?*
That is three. Each eval covers a single flow, meaning one job the application performs. A product with six flows calls for six evals. Build the one that is needed now and stop there, without attempting a unified eval for everything.

*Should a model score the outputs?*
Only where code cannot. If a programmatic check exists for the property being measured, use it in preference to an LLM grader (a model acting as judge). Comparing a document's tag against its known label is an example of something code can decide directly.